Suppose a Claude Code mod's shared counter stood at 4 when your session started, and a second local session then pressed its button three times. Your next press displays 8 and stores 8, with the other session's three presses counted. That result comes from the button re-reading the mod's shared `$.store` with `$.store.get` inside `onPress`, just ahead of `$.store.set`, instead of adding to the number loaded at `session.start`. Only a write arriving between those two calls would be missed.